For months, a car-repair manual assistant has sent 60 MB requests to `POST /v1/messages` on the first-party Claude API without trouble. Its developer then tries a request of the same size against the agent session endpoints, and it comes back with HTTP status 413.

The 413 `request_too_large` error means that the request exceeded the maximum size for the endpoint it was sent to, and that maximum differs by endpoint. Messages and Token Counting accept up to 128 MB, so 60 MB fits there. The Sessions, Agents, and Environments endpoints, which are the beta APIs for Claude Managed Agents, accept up to 32 MB. The developer has to bring the session request within 32 MB before sending it again. These figures are the ones that the first-party Claude API enforces.